**None of my tools use `always_ask`, so I can skip writing approval handling for Managed Agents entirely. Correct?**

Not if any of them use the `auto` permission policy. In the Claude Managed Agents beta (`managed-agents-2026-04-01`), a tool call gets `"evaluated_permission": "ask"` in two cases. One is the `always_ask` policy. The other is `auto` when it reaches no determination about the call. A toolset configured like this can therefore still stop and wait for you:

```json
{
  "type": "agent_toolset_20260401",
  "default_config": { "permission_policy": { "type": "auto" } }
}
```

Keep a handler that watches tool-use events for `ask` and replies with a `user.tool_confirmation` event whose `result` is `allow` or `deny`. When nobody is watching the run, that handler should answer `deny`. Never have it answer `allow` to every paused call.